The simplified cell-counting example in the instrument-data-to-allotrope flattening guide (Anthropic's Bio-Research plugin) shows how ASM JSON nests. A `cell-counting-aggregate-document` holds a `device-system-document` and a `cell-counting-document` array. Inside that, a `measurement-aggregate-document` holds the analyst, the measurement time and a `measurement-document` array. Quantities are objects with `value` and `unit`, and each sample flattens to one CSV row. Shortened to one sample and one quantity:

```json
{
  "cell-counting-aggregate-document": {
    "device-system-document": {
      "device-identifier": "VCB001",
      "model-number": "Vi-CELL BLU"
    },
    "cell-counting-document": [{
      "measurement-aggregate-document": {
        "analyst": "jsmith",
        "measurement-time": "2024-01-15T10:30:00Z",
        "measurement-document": [
          {
            "sample-identifier": "Sample_A",
            "viability": {"value": 95.2, "unit": "%"}
          }
        ]
      }
    }]
  }
}
```